**I've always baselined API migrations on request failure rate. Same approach for Claude's preserved thinking?**

Switch the unit from requests to conversations. The baseline for a preserved-thinking migration on the Claude API is the share of conversations in your test slice that have a first break, meaning a turn at which a replayed `thinking` block first fails the match against its conversation. If 12 of 50 conversations have a `first_break_turn` in the `drop_block_probe.py` summary, the baseline is 24%. A per-request rate overstates the damage, because one stale block fails on every later request that replays it. The share is meaningful only for a slice captured on the target model, such as Claude Fable 5.2, that replays thinking on most turns.